Amara has just become the administrator for Claude Code at a game studio, and she wants to understand the governance side of the tool she now looks after. A colleague left her a folder of bookmarks with no labels, and she would rather work from an organized reading list.

Claude Academy's "Set up and govern Claude Code" page supplies one. Its Reference list includes five Claude Code guides on governance topics for organizations: "Security model," "Server-managed settings," "Zero data retention," "Data usage," and "Legal and compliance." Amara can replace the folder with these five titles and open whichever fits the question in front of her, such as "Server-managed settings" for settings or "Data usage" for how data is used.